An insurance-claims triage tool has had its Claude system prompt rewritten nine times in pursuit of a smaller bill, and its developer notices that nearly all the savings arrived with the first two rewrites. That pattern is the expected one. In an eval-driven cost-reduction search, where each prompt variant is scored for cost and quality on the app's own eval, the wins come in rounds 1-2.

The search therefore caps prompt work at about 3-4 rounds. The count is per model, so if the triage tool is being evaluated on two Claude models, each gets its own allowance. Rounds can also end before the cap: two consecutive variants that fail to beat the incumbent (the best configuration so far) beyond the eval's noise band are a stop signal. By either measure, rounds five through nine on a single model should not have been run.